**Q: Does a scheduled morning digest in anthropics/commerce-agents need its own agent?**

It doesn't. A scheduled digest is one headless turn of the same merchant agent, the reference agent that otherwise works with an operator in their back office over one `MerchantBackend`. The implementation is this script in the repository:

```
merchant-agent/managed-agents/scheduled-digest/run_morning_digest.py
```

The digest consists of a single turn, and it runs the existing merchant agent instead of a second one built for reporting.